**Q: Claude Office add-in: one manifest for Excel and Outlook both?**

No, Outlook has a separate manifest. The `claude-for-msft-365-install` plugin generates one file per host you chose, filled with the org-wide values (those that don't vary per user). The `office` host covers Excel, Word and PowerPoint, and the `outlook` host covers Outlook:

```bash
node "${CLAUDE_PLUGIN_ROOT}/scripts/build-manifest.mjs" office  manifest.xml         <key>=<value> ...
node "${CLAUDE_PLUGIN_ROOT}/scripts/build-manifest.mjs" outlook manifest-outlook.xml <key>=<value> ...
```

After generation, each file is validated:

```bash
npx -y office-addin-manifest validate manifest.xml
npx -y office-addin-manifest validate manifest-outlook.xml
```

This is Step 4 of the setup wizard, in which Claude follows the plugin's `commands/manifest.md`. The commands need Node.js, since they run through `node` and `npx`.